**Availability of structured outputs**

Structured outputs, which make Claude's responses follow a schema, are available on every model through the Messages API at `/v1/messages`. The supported platforms are the Claude API, Amazon Bedrock, Amazon Bedrock (bedrock-runtime), Claude Platform on AWS, Claude Models on Google Cloud (Anthropic managed), Claude Models on Google Cloud (Google managed), and Microsoft Foundry. Managed Agents is the exception, and the feature is not available there.